**Remote sessions: Computer access and Routines defaults**

Remote sessions, on the Capabilities tab of a Claude Enterprise custom role, is where Computer access and Routines (now named Scheduled tasks) can be turned off. If either is on for the organization, custom roles that include Chat, Claude Code, Cowork, Chat and Cowork unified, or Claude in Chrome have that capability turned on, so users' access doesn't change. Roles set to "All capabilities" or "All generally available" include both automatically.